The night before a board meeting, an executive assistant finds that the charts in the slides are out of date. He worries that errors have crept in, and he would also like the firm's slide layouts to be reusable next quarter.

The financial-analysis plugin in Anthropic's Claude for Financial Services includes three presentation skills that fit. The deck-refresh skill re-links and refreshes embedded charts and tables across a deck. The ib-check-deck skill runs quality control (QC) on presentations for errors and consistency. Neither of these has a slash command; skills are methods that Claude draws on automatically when relevant.

The third, ppt-template-creator, creates reusable PPT template skills and is triggered explicitly with `/ppt-template`. The repository describes that command as the way to teach Claude a firm's branded PowerPoint layouts.